**Spotting model requests and summarization in a session**

A developer tracing what happens inside a Managed Agents session can see, on the Claude API's beta event stream, when the agent calls the model and when its context gets summarized. The moment the agent begins a model request is reported as `span.model_request_start`, and the completion of that request as `span.model_request_end`. Summarization of the context, known as context compaction, is reported by an event of type `agent.thread_context_compacted`.